**Why didn't Claude run my function?**

*I passed my schema in `tools` and expected Claude to execute `get_current_datetime` for me. All I got was a block with type `"tool_use"`. Is something broken?*

Nothing is broken. With a function that you describe through a JSON schema in the `tools` parameter of the Claude Messages API, your code does the executing. The block you received is a ToolUse block, and it contains Claude's instructions about which tool to call and what parameters to use. Your code extracts that tool call information, namely the function name and the input parameters, and then runs the function. Afterward you send the tool result back to Claude with the complete message history, and Claude gives its final response.